Marta runs a logistics team's internal tooling. Her colleagues have written long, structured playbooks that tell an AI agent how to handle a delayed shipment step by step, and she pastes them into each assistant by hand. She wants to know who is working on a standard way for agents to find and receive such instructions through the Model Context Protocol (MCP).

That work belongs to the MCP Skills Over MCP Working Group. It defines how "agent skills", meaning rich, structured instructions for agent workflows, are discovered, distributed, and consumed through MCP. Those three verbs match Marta's problem: how an agent learns a playbook exists, how the playbook reaches it, and how it gets used. The group maintains the official Skills extension in the GitHub repository modelcontextprotocol/ext-skills, which holds the specification and the group's documents, so that repository is where Marta should start reading.